**Where is the endpoint for Claude message threads?**

*I'm new to the Claude API and expected a separate threads URL where I'd create a thread object first. I can't find one. What do I call?*

You call the regular Messages API. Message threads (beta, header `message-threads-2026-08-12`) apply to `/v1/messages` requests that include the `thread` parameter, and the response is the usual message. A thread is a conversation the server keeps briefly so you can skip re-uploading it. Your first request sends everything plus `"thread": {"type": "create"}`. Later requests send just the new messages, leave out `system` and `tools`, and add:

```json
"thread": {"type": "continue", "previous_message_id": "<previous id>"}
```

The `previous_message_id` value is the `id` of the previous response. No API exists to list, read, or delete a thread.